**My understanding is that Anthropic's Bio-Research plugin chains several tools together for literature reviews and drug discovery. Correct?**

Correct. Both are common workflows in the Bio-Research plugin, and each draws on three kinds of data source or tool. The literature review workflow searches the literature database for papers, gets the full text through journal access, and creates figures with the scientific illustration tool. The drug discovery workflow searches the chemical database for bioactive compounds, uses the drug target database to prioritize targets, and reviews clinical trial data.